# Briefing for IT Teams: Zoom Quality of Service Subscription

**What it is.** According to the QSS monitoring guide in the partner-built Zoom plugin for Claude (part of Anthropic's knowledge-work-plugins repository on GitHub), Zoom's Quality of Service Subscription, or QSS, delivers quality-of-service telemetry in near real time. It covers three Zoom products: Meetings, Webinars and Phone. The intended audience is IT teams who want to watch network quality, find the cause of problems and follow performance at scale.

**What it is used for.** The guide lists five use cases:

- *Network monitoring* tracks network quality across the organization.
- *Troubleshooting* diagnoses call quality issues in real time.
- *Capacity planning* draws on bandwidth usage patterns.
- *SLA compliance* monitors meeting quality for service-level agreement reporting.
- *Proactive alerts* notify IT when quality degrades.

**Where the data can go.** QSS data can be integrated with Splunk, Datadog and Grafana. It can also feed custom dashboards and ITSM (IT service management) tools.

**What has to be in place.** Three items are required before QSS can be used. The Zoom account must be Business or Enterprise. The account must carry the QSS add-on subscription. A webhook endpoint, meaning the address at which the organization receives QSS events, must be configured. The guide adds a fourth item, an internal dashboard system, and marks it as recommended.